A code reviewer at a market-research firm notices that a teammate's transcription service exposes a public address for batch notifications. She asks how the service can tell that an incoming message really came from Zoom.

The partner-built Zoom plugin in Anthropic's knowledge-work-plugins GitHub repository addresses this in the environment-variable reference for its scribe skill. `WEBHOOK_SECRET` is the HMAC secret used to verify Zoom callback signatures. HMAC is a way of signing a message with a shared secret, so the receiver can check the signature against that secret.

The reference labels the variable "Optional but recommended." It sits beside `WEBHOOK_URL`, the optional public HTTPS callback for batch notifications. The teammate had left the secret unset because it is not required. The reviewer asks him to follow the recommendation, set `WEBHOOK_SECRET`, and use it to verify the signature on Zoom's callbacks.